Priya runs sign-in for an engineering department. Her identity provider (IdP) doesn't send a flat list of groups. Its token carries a list of objects, one per application, and each object holds that application's roles. She can't point a plain claim name at the roles she needs.

The Claude apps gateway handles this shape with `oidc.groups_jsonpath`. In `gateway.yaml`, the gateway's configuration file, she sets `groups_jsonpath` in place of `groups_claim`, the key that names the token claim carrying group membership. The gateway then reads groups out of the list of objects.

Before adding the key, she checks every gateway replica. `groups_jsonpath` requires v2.1.331 or later on each one, because an older gateway fails to boot when the key is present. Two of her replicas are behind, so she upgrades them first and edits the file afterward.